Claude Code 2.1.345 and later also signs developers in with Entra ID when two conditions hold: the Microsoft Foundry configuration for Claude Desktop on 3P is managed from the Enterprise Admin Console, and developers sign in to the organization from Claude Code in the terminal. The exception is when `inferenceFoundryAuthFlow` is `broker` and browser sign-in hasn't been allowed. Where Claude Code signs developers in, their own Azure credentials and Microsoft Foundry keys don't sign model requests. Administrators should prepare in-app sign-in to the cloud provider before developers update.